**We don't have any HLA prediction software on our GPU box. What happens to the immunogenicity part of a Binder Gauntlet run?**

Immunogenicity gets listed under "not checked". The Binder Gauntlet skill in anthropics/life-sciences covers only the computable part of immunogenicity, and that part depends on an HLA class II binding predictor such as NetMHCIIpan, IEDB consensus or MixMHC2pred. The predictor has to be installed, and licensed where a licence is required. When one is available, Claude scans the design's 15-mers (15-residue peptides) against a reference DRB1 panel. The skill's reference notes that NetMHCIIpan carries academic/commercial restrictions, so check the licence before installing it.